Ingrid's company sells a project-management app that stores meeting transcripts. Her manager wants a button that shows the key takeaways of a meeting. She has a working command-line script that calls Claude and assumes that a real product needs something quite different.

The Claude API call stays the same: it is `messages.create`, wrapped in a route handler, the server code behind an endpoint. A summarize endpoint pulls the transcript from the database, sends it to Claude with a system prompt such as "extract insights and risks," saves the result back on the row, and returns it to the UI. With the Anthropic TypeScript SDK, where `client` is `new Anthropic()` and `transcript` is the text loaded from the database, the call inside the handler is:

```typescript
const response = await client.messages.create({
  model: "claude-sonnet-5",
  max_tokens: 2048,
  system: "extract insights and risks",
  messages: [{ role: "user", content: transcript }],
});
```